**Q: My job in anthropics/claude-code can't run in auto permission mode. I assume the approved route is an exemption with a reason, rather than turning off the hardening check?**

That's correct. The repository's `CLAUDE.md` says that a job unable to meet the egress-firewall runner protection or the auto permission mode protection should be added, with the reason, to the matching exemption table in `.github/scripts/check_workflow_hardening.py`. It also states plainly: "Do not skip or weaken the check." The check in question is the one run by `.github/workflows/workflow-hardening.yml`.

For your case there is an extra rule. A job listed in `EXEMPT_FROM_AUTO_MODE` must set no permission mode at all, so the exemption doesn't let you substitute a different `--permission-mode` value.